**Q: Everything else I call for Claude Managed Agents in PHP starts with `$client->beta`. Which method uploads an input file, and what do I pass it?**

The upload is `$client->files->upload()`. Open the local file, wrap the handle with `FileParam::fromResource()` from `Anthropic\Core\FileParam`, and give it a content type:

```php
use Anthropic\Core\FileParam;

$csvPath = 'orders.csv';
$file = $client->files->upload(
    file: FileParam::fromResource(fopen($csvPath, 'r'), contentType: 'text/csv'),
);
echo "File ID: {$file->id}\n";
```

The returned object's `$file->id` is the file ID. Keep it, because uploading and mounting are separate steps. To make the file available to an agent, pass that ID as a file resource when you create the session with `$client->beta->sessions->create()`.